**`suppressAlwaysAllowRule` on connector tools**

`suppressAlwaysAllowRule: true` was a value that `canUseTool` options carried, in the TypeScript Claude Agent SDK, for connector tools that an organization had set to require approval. Version 0.3.292 introduced this behavior so that hosts could hide their "always allow" choice for such tools. It did not last: version 0.3.300 reverted the change, so the options stopped carrying the value for that reason.